Claude, Anthropic's AI, is used by customers inside the monday.com work management platform through four capabilities, according to an August 2026 claude.com article. They are monday Agents (custom agents built with prompts), Bring Your Own Agent or BYOA (Claude Managed Agents joining the platform), Pre-built Agents from the monday Agents Store, and the Claude Coding integration.